The review-reputation skill in Anthropic's Small Business plugin includes a check that comes before any writing. Claude is told to look for an existing owner response to a review before drafting anything. The response-patterns reference states the rule that the check serves in plain terms: "Do not respond to a review the owner has already answered." It appears under the reference's guidance on timing.